The Verification Portal is where an organization finds out which Anthropic programs it can apply for and submits its application. Anthropic runs several verification programs, the Cyber Verification Program among them, and also offers access to models that might not be generally available. Applying is the first step: after approval, Anthropic issues a program to the organization, and in the Claude Console that program then applies to workspaces.